**An unset default that changes between Sonnet versions**

A developer maintains a pull-request review bot on Claude Sonnet 5.5. The code never says how hard the model should work, and the team tuned its expectations around whatever the default produced. Now the bot is due to move to Claude Sonnet 5.6 (`claude-sonnet-5-6`).

The setting involved is effort, and its default differs between the two versions. Claude Sonnet 5.5 defaults to `high`, while Claude Sonnet 5.6 defaults to `medium`. A request that leaves effort unset therefore runs at a different level after the upgrade, with no code change to flag it. Thinking is also always on with Claude Sonnet 5.6.

Because the bot has been relying on the `high` default, the developer should test several effort levels on Claude Sonnet 5.6, for instance on sample pull requests, and then set the chosen level explicitly in the request.